Free accounts on the main Zoom REST API have a short-window limit and a daily limit in each of four endpoint categories, according to the rate-limits reference in the Zoom Plugin, a partner-built Claude plugin. Light endpoints allow 4 requests per second and 6,000 per day. Medium endpoints allow 2 per second and 2,000 per day, and Heavy endpoints 1 per second and 1,000 per day. Resource-Intensive endpoints are counted by the minute, at 10 per minute and 30,000 per day.